Claude Opus 4.6 arrived with changes to Anthropic's product line, announced on February 5, 2026. Two existing products were updated and one new product was introduced. Cowork was updated to deliver more polished outputs on the first pass, such as financial models and presentations. Claude in Excel became better at handling long-running tasks. The new product, Claude in PowerPoint, was released as a research preview in beta for natively building and iterating on decks and presentations.